**We call Claude twice per chat turn, once to display and once to save. Wasteful?**

*My understanding was that a streamed response is gone once printed, so our Python app repeats the request without streaming to get something to store.*

Drop the second call. In the Claude API Python SDK, `client.messages.stream()` accumulates state while you read from it. Loop over `stream.text_stream` to print chunks as they arrive, then call `stream.get_final_message()` inside the same `with` block to receive the full message.

```python
with client.messages.stream(
    model="claude-opus-5-6",
    max_tokens=64000,
    messages=[{"role": "user", "content": "Hello"}]
) as stream:
    for text in stream.text_stream:
        print(text, end="", flush=True)

    final_message = stream.get_final_message()
```

`final_message` includes the assembled text, tool inputs and usage. The lower-level `messages.create(..., stream=True)` form doesn't accumulate a final message.